Anthropic's invention-intake skill, found in the ip-legal plugin of the claude-for-legal repository, has a specific § 101 eligibility red flag for AI/ML inventions. It assigns 🔴 when the claim is to the function itself, such as recommend, classify or predict, and lacks the specific technical means that improves how the computer performs that function. The flag comes from a first-pass screen and is not a patentability opinion.